What happened, when, in which organization and by whom: each record from `GET /v1/compliance/activities` in the Claude Compliance API answers these with a fixed set of fields. The kind of event is in `type` (for instance `claude_chat_created`), the time is in `created_at` as RFC 3339 text, the organization is in `organization_id` and `organization_uuid`, and the performer is in `actor`. A unique string `id` identifies the record. Extras vary by type, like `claude_file_id` for file events or `claude_chat_id` for chat events. This shape is the Activity object.